# True or false: five claims about Claude structured outputs

Structured outputs are the Claude Platform feature that shapes Claude's response to a JSON schema. Judge each claim before reading its answer.

**1. "Structured outputs are still in beta on the cloud platforms."**
False. The feature is stable, and it has stable status on the Claude API, Claude Platform on AWS, Amazon Bedrock, Amazon Bedrock (bedrock-runtime), Microsoft Foundry, and Claude Models on Google Cloud in both its Anthropic managed and Google managed forms.

**2. "Nothing at all is cached, because the feature is eligible for zero data retention."**
False. Eligibility for zero data retention (ZDR) is qualified. Prompts and Claude's outputs are not stored, but the JSON schema is cached for up to 24 hours since last use. The schema is the only thing cached.

**3. "The ZDR eligibility comes with model-related restrictions."**
True. Restrictions apply to Covered Models.

**4. "Setting `strict: true` on a tool brings different retention terms."**
False. That setting enables strict tool use, which shares its grammar pipeline with structured outputs. The same qualified ZDR terms cover it: Covered Models have restrictions, prompts and outputs go unstored, and just the JSON schema is held in cache, for up to 24 hours since it was last used.

**5. "Claude Fable and Claude Mythos models can return structured outputs."**
True for these IDs. In the Claude Fable family they are `claude-fable-5-2`, `claude-fable-5-1` and `claude-fable-5`. In the Claude Mythos family they are `claude-mythos-5-2`, `claude-mythos-5-1`, `claude-mythos-5` and `claude-mythos-preview`.